HubSpot, according to the gotchas reference of the `crm-autopilot` skill in Anthropic's small-business plugin, dedupes contacts on an exact email match. Letter case therefore counts: `Sarah.Lin@acme.com` and `sarah.lin@acme.com` are treated as distinct. If the owner already created one of them and the skill then creates the other, a silent duplicate contact appears in the CRM. The reference says this outcome destroys the owner's trust in the skill.